**Q: Can the ad-manager skill give me the exact ROI of each campaign?**

According to the skill, no such number exists. The ad-manager skill in Anthropic's Small Business plugin warns Claude against reporting one return-on-investment figure as fact, because the ad platform and the CRM (the customer records system) measure different things and always disagree. A report like this is marked as bad:

```
Paid social ROI: 4.2x
```

The skill calls a single confident figure fiction. It also points to a practical risk: owners carry these numbers to lenders and partners. It acknowledges that owners do ask for "the exact ROI of every campaign," and it says the honest answer is that the exact figure isn't there to give.